**Q: How does the clinical-trial-protocol skill suggest checking whether my trial's conclusions hold up when data are missing?**

Anthropic's clinical-trial-protocol skill (anthropics/life-sciences) lists five sensitivity analyses for missing data:

1. Complete case uses observed outcomes only, under the MCAR (missing completely at random) assumption.
2. Worst-case gives the intervention arm the worst outcome and the control arm the best, which is conservative.
3. Best-case reverses this, with the best outcome for intervention and the worst for control, which is optimistic.
4. Tipping point identifies the assumptions that would change the conclusions.
5. Pattern-mixture models outcomes by missingness pattern, and it applies if missingness is potentially informative.

These accompany the primary missing-data method chosen for the protocol.